**Q: I lose an afternoon every sprint writing up the retro, and then the on-call handoff on top of it. Is there a Claude product that can take a first pass at both?**

Yes, Claude Cowork can do this. From the sprint cycle that just closed and your team's chat channels, it drafts two documents. The first is the sprint retro, covering what shipped, what slipped and which themes are worth discussing. The second is a separate on-call handoff with what the next rotation needs to know. Claude Academy presents the workflow as a 10-minute engineering use case titled "Write the sprint retro and on-call handoff." Its example reads the closed cycle from Linear and the channel history from Slack, both through connectors.